**Do we have to reinstall the Claude app in Slack if the claim code fails?**

*The Claude Tag setup page told me the claim code is invalid, expired, or already used. My plan was to reinstall the app and start over.*

Skip the reinstall, because it isn't required for this error. All you need is a new code. Ask the Slack admin to send this again:

```
@Claude connect
```

Paste the fresh code on the setup page as soon as Claude posts it. Timing matters because Claude Tag pairing codes expire 15 minutes after they are posted and can be redeemed only once, so coordinate with the admin and have the setup page open.